A model switch in the middle of a Claude API conversation takes one main edit: the model ID. The whole conversation continues to go out with each request. Thinking blocks, which carry reasoning from earlier turns, stay in the history, and a single history serves every model involved. Under preserved thinking, which decides what blocks a supported model can use, code should neither strip thinking nor maintain per-model histories.